Code from a sandboxed command can end up running outside Claude Code's sandbox when one particular Linux option is enabled. Anthropic describes this as "a real tradeoff" and for that reason advises enabling the option only in the places where it is needed. The option exists so that sandboxed commands can create user namespaces, something tools like Chromium depend on, and its name is `sandbox.allowNestedUserNamespaces`.